Noor, a data engineer, is designing a table to record her company's Plugin collections. She wonders which columns she needs and whether she must build logic for renames.

List Plugin Marketplaces in the Claude API (`GET /v1/organizations/plugin_marketplaces`) returns one object per plugin marketplace, the place where Plugins live. Its identifying fields are these:

- `type` is always `plugin_marketplace`.
- `id` is prefixed `marketplace_`, as in `marketplace_01HxQ3v9KpZ2mTn8RwLc4Ys7`.
- `created_at` is an RFC 3339 timestamp.
- `owner` is the organization, or the member whose personal marketplace it is.
- `name` is fixed for the marketplace's lifetime.

Because `name` never changes, Noor can skip rename handling. An organization-owned entry shows `"owner": {"type": "organization"}`. The endpoint belongs to the Plugins API, which is available to Claude Enterprise organizations only; Claude Platform (Claude Console) organizations and those with HIPAA readiness enabled cannot call it.